The Remesh connector for Claude has audience tools that include `estimate_audience_count` and `apply_recruit_audience`. Remesh is a research platform for structured conversations with hundreds of real participants at once, and recruiting targeted audiences is one of the tasks that the connector supports. Both tool names appear in the list of tools on the connector's Claude marketplace listing.